A measured speedup in a Claude API application is not adopted just because its timings look good. Someone has to pick it: the user reviews the final numbers and names the result they want. Silence at that point means no result gets applied. This end-of-work decision is one of the moments that need the user's yes in the `/claude-api latency-optimize` workflow.